A nightly data-cleaning job built on Claude Managed Agents seems stuck, and the on-call developer is already working in a terminal. His workaround is to fetch the session over and over and compare its `status`, which tells him it is `running` but not what the agent is doing.

A Managed Agents session produces an event stream, and the `ant` CLI can follow it live from the shell. With the session ID in `$SID`, he runs:

```sh
ant beta:sessions:events stream --session-id "$SID" --format yaml
```

The command sits under `beta:sessions:events`, and `--format yaml` prints the events as YAML. Watching the stream also reveals failures that polling the status would miss, because errors surface as `session.error` events and not as a status value.